A florist has approved a week of social posts and needs eight designs to pick from before the shop opens. Watching them arrive one at a time would eat her morning.

The canva-creator skill, part of Anthropic's Small Business plugin in the anthropics/knowledge-work-plugins repository, tells Claude to generate Canva designs in parallel. Its gotchas file, a list of common failure modes, pictures the sequential approach as generate, wait, show, repeated for 8 designs, while the owner "watches a slow drip for 10 minutes." Each design made alone adds another round trip of waiting.

The order Claude is told to follow has five steps. It fires all designs in the current batch at once, polls all the jobs concurrently, exports each design once every job is complete, verifies the exports visually, and only then presents them. The florist waits once and sees a checked set together.